# The Google Calendar Connector in Claude: Scope and Data Access

A connector links Claude to an outside service. The Google Calendar connector gives Claude two kinds of ability. It can read, answering questions about your meetings, their attendees, and your availability. It can also write: Claude adds, changes, or deletes events for you and responds to invitations. Writing deserves attention before you begin, because in some settings, such as the **Auto** permission mode, Claude can change the calendar without asking first.

**Availability.** All Claude plans include the connector: Free, Pro, Max, Ultra, Team, and Enterprise. Team and Enterprise add one condition. Members don't see Google Calendar in their connector list until an Owner or Primary Owner enables it for the organization. If your organization's calendars are in Outlook or Teams, the Microsoft 365 connector is the one to use instead.

**What Claude can reach.** You authenticate directly with your Google account, and Claude accesses data only from the account you connected. The calendar permissions you already have continue to apply, so a calendar you can't access is one Claude can't search. For each question, Claude retrieves the minimum information needed to answer it.

**When Claude reads.** The general rule is that Claude reads your calendar only when your request calls for it. Two features are exceptions:

- Claude Duet checks your connected apps every few hours.
- Claude Meetings, which is in beta, also uses your Google Calendar connection and works differently.